**Asked by a careful newcomer:** Our database should be fine for a simple redeploy of the earlier self-hosted Claude Managed Agents release. Is there anything that could still quietly delete session files along the way?

**Answer:** Yes: idle cleanup, which deletes a session's `/workspace` files once the session has been idle for a set time. On 0.17.x or earlier, and after any database restore, it can delete files that you still need. Disable it for every rollback. Your plan to redeploy doesn't exempt you, because a redeploy can end in a restore if the old release refuses the database. Make the change in the files of both releases, old and new, so that cleanup stays off whichever one you end up starting.